Two vaults attached to the same Claude Managed Agents session may both hold a credential for the same MCP server. A credential's key, such as `mcp_server_url`, has to be unique only among active credentials inside a single vault, so the overlap across vaults is possible. This beta feature settles the tie with a simple rule: whichever vault matches first supplies the credential. The vaults in question, each a store of credentials, are the ones passed at session creation through `vault_ids`.